**Q: I'm new to working on a team. Why does Graphite treat code review as such a big problem to solve?**

Anthropic's case study on Graphite, a developer platform with a Claude-powered code reviewer, calls code review a critical bottleneck in modern software development. Big tech companies like Google and Facebook have sophisticated internal tools to manage it, the case study says, while most engineering teams struggle with basic GitHub workflows. Without proper tools, developers wait hours or days for feedback and then begin another round of fixes and re-reviews. Graphite co-founder Tomas Reimers put it this way: "The open secret in dev tools is that almost every company builds tooling on top of GitHub to improve it for teams."